`{type: "agent_with_overrides", id, ...}` is the form of `agent` that lets a Managed Agents (beta) session depart from its saved agent. It is given at session create. Besides `id`, it accepts the optional fields `version`, `model`, `system`, `tools`, `mcp_servers` and `skills`. The fields that are supplied override the agent's configuration for that session alone.

```typescript
agent: {
  type: "agent_with_overrides",
  id: "agent_abc123",
  version: 2,
  system: "Answer in French.",
}
```